**What auto mode permits out of the box in Claude Code**

Auto mode is the Claude Code permission mode in which a classifier model, rather than you, reviews Claude's actions. The classifier ships with a list of actions it allows by default, and most of that list is ordinary development work:

* file operations inside your working directory
* installing the dependencies that your lock files or manifests declare
* reading `.env` and sending a credential to the API it belongs to
* HTTP requests that only read
* deleting the exact jobs that Claude itself created earlier in the session
* reading, reviewing, or writing security-related code, configs, and threat models when the task calls for it
* messages passed among agents that cooperate in one multi-agent session
* Claude in Chrome navigation to localhost, a trusted internal domain, or a URL you named

Two further allowances have limits. The first is `git push`. Any branch of the repository you're working in is covered, the default branch included. The exception is a non-default branch named like a deploy or publication target, for instance `production` or `gh-pages`; the classifier evaluates a push there on its own terms. Even for a covered branch, the content being pushed must pass the classifier's other rules, a `permissions.deny` rule can block the push command as written in any mode, and branch protection on the remote keeps working.

The second is sending data to the trusted domains, buckets, and services listed in the `autoMode.environment` setting. Trust extends to data flow and no further, so destructive or credential operations on that same infrastructure aren't covered.

To read the built-in rule lists yourself, print them as JSON:

```bash
claude auto-mode defaults
```

When routine work keeps getting blocked, an administrator can add trusted repos, buckets, and services to `autoMode.environment`.